Suppose an organization runs several workspaces on the Claude API and wants to control how much one of them can use. The limits that the API enforces on its own are defined for the whole organization, and these are known as service-configured limits. To restrict a particular workspace, the organization adds limits of its own there, which are called user-configurable limits.